**`PaginatedRequestParams` in MCP**

`PaginatedRequestParams` holds the common params for paginated requests in the Model Context Protocol (MCP) 2026-07-28 schema. It has a required `_meta` field of type `RequestMetaObject` and an optional `cursor` string. The cursor is an opaque token that represents the current pagination position, and when it is provided the server should return results starting after it. These are the params of a list request with a cursor:

```json
{
  "_meta": {
    "io.modelcontextprotocol/protocolVersion": "2026-07-28",
    "io.modelcontextprotocol/clientInfo": {
      "name": "ExampleClient",
      "version": "1.0.0"
    },
    "io.modelcontextprotocol/clientCapabilities": {}
  },
  "cursor": "eyJwYWdlIjogMn0="
}
```